**New to this, sorry if it's obvious. I have nothing yet, no outline and no slides. Can Claude for PowerPoint produce a whole presentation for me?**

It can produce a full draft. Open a blank deck in PowerPoint and describe your goal to the Claude for PowerPoint add-in in plain language. Claude builds a draft with a logical structure and professional defaults, and you refine it from there.

Two prompts show the level of detail that works: "Create a 10-slide deck walking through our market entry hypotheses" and "Build an internal project update presentation with timeline and next steps." Review the result yourself, since Claude for PowerPoint is not recommended for final client deliverables without human review.